The label printer at a small bakery fits only a short product description per sticker. The shop's developer put a length limit in the schema that goes to Claude, removed her old length check, and later found a sticker with text running off the edge.

Structured outputs make Claude's JSON follow a schema, yet the Claude API doesn't enforce string lengths, and it doesn't enforce some nonstandard JSON Schema keywords either. Those values have to be checked in application code after the response arrives. In TypeScript, given a parsed `label` object, the check is short:

```typescript
if (label.description.length > 40) {
  throw new Error("Description is too long for the sticker");
}
```

Turning the printer into a tool wouldn't close the gap. Strict tool use (`strict: true` on a tool) validates tool names and inputs against a schema, but string lengths and those keywords go unenforced in strict tool inputs as well.